An instructional designer has been asked to sketch how a large course could give each student personal feedback while keeping the professor informed about who is struggling with what.

One design comes from Jeff Rubin of Syracuse University, who described it in a Q&A with Anthropic as something he is trying to build. The professor lectures first, then puts out a case study challenge based on the material. As students respond, Claude assesses where each one stands and gives tailored feedback. All of that flows into learning analytics, data on student progress, so the professor has a real picture of the class. Rubin noted that the picture changes with every class session, since a student might struggle with one topic and excel at the next.